A bioinformatician gets a reply from Claude that mentions his preferred genome build, although his question never named it. He had assumed Claude saw only the sentence he typed, and he wants to trace where else information can come from.

Claude's context window can hold six kinds of material:

- the system prompt, which Anthropic writes and which is in every chat
- his global instructions, also in every chat
- memory notes that Claude writes, if memory is turned on
- files from a folder, read when the task needs them (in a Claude project, Claude can read all of them in every chat)
- a skill's instructions, loaded when the skill is triggered
- his own message

His message comes after the standing instructions. To find where the genome build came from, he can consider what he put in his global instructions or files, or shared while memory was on.